**Q: I limited a team to Sonnet in our Claude apps gateway policy. Now they can get a 400 as soon as they start Claude Code, and it goes away once they choose a model with `/model`. How do I spare them that step?**

Their `availableModels` list excludes Claude Code's default model, so requests can fail with a `400` until a listed model is picked. Add `enforceAvailableModels: true` to the same `cli` block:

```yaml
    - match: { groups: [eng-contractors] }
      cli:
        availableModels: [claude-sonnet-4-6]
        enforceAvailableModels: true
```

When the list contains an alias such as `sonnet` or a built-in ID such as `claude-sonnet-4-6`, sessions start on one of those models, and the Default option in `/model` resolves to it. A list with neither kind of entry also needs `model` set to one of the listed IDs.